What a team measures changes as subagents are folded into a main agent loop. Anthropic suggests beginning by scoring the final message against a rubric to follow answer quality. As long as an orchestrator dispatches work, the extra question is "did it pick the right subagent?", which Anthropic calls routing accuracy. Once that subagent is gone, the question becomes whether the correct skill was loaded or the correct tool called. The measure that counts most when one architecture is compared with another, and the one Anthropic's October 2026 guidance says to build toward gradually, is the task-completion eval.